**Q: Aren't verification steps in an Agent Skill overkill? Mine makes destructive changes, but the instructions are very detailed.**

Detailed instructions don't replace checks, because Claude can make mistakes on complex, open-ended tasks. An effective Skill includes validation or verification steps for critical operations, and feedback loops for tasks where quality is critical.

The plan-validate-execute pattern suits destructive changes, batch operations and high-stakes work. Claude first writes a structured plan, such as a `changes.json` file, and a script validates it before anything is applied. The full flow is analyze, create the plan file, validate the plan, execute, and verify. Specific error messages from the validator help Claude fix issues and iterate on the plan without touching the originals.